A Messages API retry from a `limited` Claude Managed Agents sandbox can run at the normal price with no 400 fallback credit error, which is the error whose message includes `cannot be redeemed from a sandbox with restricted network access; retry without it`. This happens in best-effort mode, where the Claude API never returns that error. The normal pricing applies to a retry without an appended assistant message. Managed Agents is a beta feature under the `managed-agents-2026-04-01` header.